**Q: I heard MCP banned server-initiated requests, and I'm worried half the ecosystem broke. Was this a big breaking change?**

The authors expected minimal to no impact. SEP-2260, the Model Context Protocol proposal created 2026-02-16, prohibited only standalone server requests, meaning ones unconnected to any client request. It gave two reasons for the low estimate. First, the common patterns stayed fully supported: sampling (the server asking for LLM help) and elicitation (the server asking for more user input) still work during tool execution, resource reading and prompt handling. Second, research on GitHub found just one implementation of the standalone pattern, and the SEP author owned it. The estimate dates from the proposal, which is preserved as accepted, and the current specification holds the authoritative requirements.